**Deciding whether to finish or run tools**

After each reply from Claude, a tool use loop has to choose between showing the final answer and doing more work. The Claude Cookbook's November 24, 2025 recipe "Tool search with embeddings" makes the choice in Python with two comparisons:

```python
response.stop_reason == "end_turn"   # print the text blocks, then break
response.stop_reason == "tool_use"   # handle tool calls, collect tool results
```

The first case ends the conversation after printing each `text` block. The second walks through the calls Claude made and builds a result for each. The field that drives both paths is the `stop_reason` of the `messages.create` response.